**I reused my session-stream loop for a per-thread stream and it still breaks on `session.status_idle`. Is that the right event there?**

Change it. When draining a per-thread event stream in Claude Managed Agents (beta), break on `session.thread_status_idle`, the thread-level counterpart of the session's idle event. The stream in question comes from `GET /v1/sessions/{sid}/threads/{tid}/stream`, or `client.beta.sessions.threads.events.stream(thread_id, session_id=...)` in the Python SDK.

Keep your `stop_reason` check, because the thread event carries one in the same shape as `session.status_idle.stop_reason`, and you should inspect it just as you would at the session level. Idle doesn't always mean that the work is finished. The thread may be awaiting input, or it may be paused at the session's shared budget, reported as `stop_reason: budget_reached`.